**Claude Code's auto-mode**

Claude Code's auto-mode provides a security boundary around the bash tool: a second Claude reads the command string and judges whether it is safe. It was in research mode when Anthropic's article on agent harness design appeared on April 2, 2026. The article said the pattern can limit the need for dedicated tools (action-specific tools with typed arguments) but should only be used for tasks where users trust the general direction. It added that dedicated tools can still earn their place for certain high-stakes actions, and that the decision to promote actions to tools should be continually re-evaluated.